**Is explaining why I want something just wasted tokens?**

*I keep my prompts to bare commands. Claude Fable 5 is smart enough to work out the purpose, surely?*

Stating the purpose tends to improve results with Claude Fable 5. When the prompt carries the intent, the model can link the task to relevant information and doesn't have to infer what you are after. This matters especially for long-running agents that draw on several workstreams. A short template covers it:

```text
I'm working on [the larger task] for [who it's for]. They need [what the output enables]. With that in mind: [request].
```

For example: "I'm working on the onboarding docs for new engineers. They need to get a local build running unaided. With that in mind: rewrite the setup page."